**Inspecting a file before removing it**

Checking a file's details and then deleting it takes a single path in the Claude Files API, `/v1/files/{file_id}`, used with two HTTP methods. Sent with `GET`, the request returns metadata; sent with `DELETE`, it removes the file, an operation called DeleteFile. The metadata lookup is called GetFile, but a developer searching the SDK for it should look for a different name: the method is `retrieve_metadata`. Both calls belong to an API that is out of beta and accept requests without a beta header.